Google Kubernetes Engine (GKE) adds a version condition to rollbacks of self-hosted Claude Managed Agents. When your sandboxes run on GKE, return to release 0.16.x or earlier only if the cluster is still on GKE 1.35. The condition holds for both rollback methods: redeploying the old release on the migrated database, and restoring the database backup from before the upgrade.